`AnthropicBedrockMantleClient`, `AnthropicVertexClient`, `AnthropicFoundryClient` and `AnthropicAwsClient` are the platform clients of the Anthropic C# SDK for the Claude API. They ship as separate NuGet packages. In the same order, their namespaces are `Anthropic.Bedrock`, `Anthropic.Vertex`, `Anthropic.Foundry` and `Anthropic.Aws`. The Bedrock client is the one whose class name carries an extra word, `Mantle`.

```csharp
using Anthropic.Bedrock; // AnthropicBedrockMantleClient
using Anthropic.Vertex;  // AnthropicVertexClient
using Anthropic.Foundry; // AnthropicFoundryClient
using Anthropic.Aws;     // AnthropicAwsClient
```